`--print` mode and the `--agent <name>` flag in Claude Code both began honoring more of an agent's definition in version 2.1.119. `--print` mode now honors the `tools:` and `disallowedTools:` fields in the agent's frontmatter, which matches the behavior of interactive mode. `--agent <name>` now honors the agent definition's `permissionMode` for built-in agents.